**Neither the on-demand compaction beta nor the inline tools beta is available for my Claude setup. What now for preserved thinking?**

Without `compact-2026-09-04` (on-demand compaction) or `inline-tools-2026-09-15` (defining a tool inside a message), the matching history changes have no append-only form, meaning no way to make them purely by adding to the conversation. Preserved thinking checks that what precedes a replayed `thinking` block is unchanged, so you are left with two approaches. One is to measure and decide: find out what effect the change has, then choose whether to keep making it. The other is to freeze and replay: hold what you already sent fixed and send it again unchanged. Apply this to each beta separately, since their platform lists differ.